An accountant named Graham has fifteen years of client records in OneDrive, many saved as old `.xls` and `.doc` files, and he assumes he must convert them all before Claude can use them. That conversion is unnecessary with Claude's Microsoft 365 connector. It reads Word, Excel, and PowerPoint files, and that includes the older `.doc`, `.xls`, and `.ppt` formats. It also reads PDFs and plain text files such as `.txt`, `.csv`, and `.json`, so his exported ledgers in CSV work as they are. Where the files live depends on the account type: Claude reads them in OneDrive, and with a work or school account it reads them in SharePoint as well. Graham turns on **Microsoft 365** from the **+** menu in a conversation and asks about the files directly.